**Preparing month-end entries with Anthropic's finance plugin**

An accountant who needs to book month-end accruals for accounts payable (AP), payroll or prepaid items, record depreciation or amortization, post a revenue recognition or deferred revenue adjustment, or document an entry so auditors can review it has a matching tool in Anthropic's finance plugin. That tool is the `journal-entry` skill, published in the anthropics/knowledge-work-plugins repository on GitHub. Besides the debits and credits, it produces the supporting detail and review documentation for each entry.